After a successful afternoon demo, a nonprofit's developer wants to turn her grant-research script into an agent that works for hours on the Claude API. The demo was one prompt and one search, and she is unsure what has to be decided before it grows.

Building an agent on the Claude API comes down to three main design decisions. The first is which primitives to reach for: model parameters such as adaptive thinking and effort, and Anthropic-provided tools such as web search, code execution or memory. The second is the tool surface, meaning the set and shape of the tools Claude can call, including which actions run through a general bash tool and which get dedicated tools. The third is how to manage context and cost over long runs, which matters for an agent that reads many funding pages. She writes one planning section for each decision.